**How to pre-resize images for Claude in Python**

The most reliable way to use pixel coordinates from the Claude API is to send an image that needs no server-side resize. Compute the size Claude would choose, resize to it yourself, and the returned coordinates apply unchanged to the image you sent.

1. Pick the limits for your model. Claude 4.7 and later models take `max_edge=2576` and `max_tokens=4784`. Every other model takes 1568 for both. Here `max_tokens` means the visual-token limit for the image.

2. Compute the target size, which is the size before Claude's padding:

```python
import math

def resized_size(width, height, max_edge, max_tokens):
    def fits(w, h):
        return (math.ceil(w / 28) * 28 <= max_edge and math.ceil(h / 28) * 28 <= max_edge
                and math.ceil(w / 28) * math.ceil(h / 28) <= max_tokens)
    if fits(width, height):
        return width, height
    if height > width:
        h, w = resized_size(height, width, max_edge, max_tokens)
        return w, h
    aspect = width / height
    lo, hi = 1, width  # lo always fits; hi never fits
    while lo + 1 < hi:
        mid = (lo + hi) // 2
        if fits(mid, max(round(mid / aspect), 1)):
            lo = mid
        else:
            hi = mid
    return lo, max(round(lo / aspect), 1)
```

An image that fits is returned as is. Portrait images are swapped and solved as landscape, and a binary search finds the widest size that fits. Python's `round()` sends exact halves to the even neighbor, which matches the API.

3. Resize the image to the result and send it. As a guard, set `"transformations": {"oversized_image": "error"}` on the image block. If the image would still be resized, the API answers with a 400 that names the size that fits.

4. Use the coordinates directly on the resized image. Scaling is needed only when you want to mark the original file.